On Friday evening Amara closed her laptop while Claude Code was still working through a labeled issue backlog until the queue was empty. On Monday she expects to retype the whole finishing condition from her notes.

Retyping isn't needed. She set that condition with Claude Code's `/goal` command, and a goal that was still active when the session ended comes back when the session is resumed. She can resume with `--continue`, with `--resume`, or from the session picker:

```bash
claude --continue
```

Restoring a goal from the `claude --resume` picker requires Claude Code v2.1.239 or later. The goal returns with its turn count and timer reset, so the numbers Amara sees on Monday don't include Friday's turns or running time.